**Keeping reprocessing small in an agent that sends one-turn notes**

An agent on the Claude Messages API can limit reprocessed history to a single assistant turn each time a one-turn note expires. The condition is where the prompt cache breakpoint goes: on the last block of the user turn that the note follows. When a new user message arrives and the note stops rendering, the cache up to that turn still matches, and only the assistant reply lying between note and new message is processed again. Earlier breakpoints also keep matching. These notes are turn-scoped system messages, set with `clear_at: "next_user_message"` under the beta header `mid-conversation-system-clear-at-2026-08-21`.